Reporting "no records" to a business owner can be wrong when a Zapier action has failed quietly. Hitting the task limit, losing the app account connection and running a deprecated version each yield blank output with no error, which looks the same as an empty result. Claude is therefore directed to look at `inspect_zapier_actions` first, or at a Zap's run history when the build is a standing automation. Anthropic's Small Business plugin states the principle in its build-connector skill's Zapier reference: empty output counts as broken until proven empty.